**`voyageai.Client()` and the API key**

`voyageai.Client()` creates the client object in Voyage AI's Python library, which you use to embed texts. Called with no arguments, it automatically takes the API key from the `VOYAGE_API_KEY` environment variable. The `api_key` argument is the alternative and passes the key explicitly.

```python
import voyageai

vo = voyageai.Client()
# Alternatively: vo = voyageai.Client(api_key="<your model API key>")
```

The key shown is a model API key created in MongoDB Atlas, and using one requires `voyageai` version 0.3.7 or later.